**What to ask your Anthropic account team about flagged message access**

Two questions belong in a conversation with your Anthropic account team: does the organization still hold Anthropic's approval to turn off Anthropic Human Review, and has Anthropic enabled message reads for it? A "no" to either can explain why no flagged message can be read through the Safety Cases API. The symptom that prompts these questions is a 404 error that continues on every message read.